**Q: Our services are split between Go, Ruby and PHP. The Claude tool runner exists in all three SDKs, so I assume it streams in all three too?**

It streams in two of your three languages. The tool runner is the beta SDK helper that executes your tools and drives the agentic loop with Claude, and its streaming mode is offered in six SDKs: Python, TypeScript, C#, Go, Java and Ruby. The PHP SDK does have a tool runner, but streaming is not currently available with it. Your Go services can use `NewToolRunnerStreaming` with `runner.AllStreaming(ctx)`, and your Ruby services can call `runner.each_streaming`. In PHP, you iterate the runner with `foreach ($runner as $message)` and receive a message on each iteration instead of a stream of events.